The stats callback of `startToDiagnose`, the Zoom Probe SDK method that runs a network diagnostic, is the function that receives `stats` objects during the run. The notes to the Zoom plugin's Comprehensive Network Diagnostic Pattern recommend using it for realtime charting, with one condition attached: the callback should be kept lightweight. In the example itself it does one thing, pushing each object into an array:

```javascript
const report = await prober.startToDiagnose(jsUrl, wasmUrl, config, (stats) => {
  statsHistory.push(stats);
});
```